**Pre-launch checklist for an integration that uses the advisor tool**

Work through these items before shipping the advisor tool, the Claude Platform feature that lets an executor model consult a stronger advisor model mid-generation.

1. **Confirm the platform.** The tool is offered in beta on three platforms: the Claude API, Claude Platform on AWS, and Claude Models on Google Cloud (Anthropic managed).

2. **Send the beta header.** Requests must include `advisor-tool-2026-03-01`.

3. **Enable it the way your product expects.** With the Messages API, add an entry like this to the request's `tools` array:

   ```json
   {"type": "advisor_20260301", "name": "advisor", "model": "claude-opus-5-6"}
   ```

   With Managed Agents, set `advisor` in the agent's `multiagent` block. Leave out `max_uses` and `max_tokens` in that case, because Managed Agents has no such options for the advisor.

4. **Check both model IDs against the supported list.**
   - Fable: `claude-fable-5-2`, `claude-fable-5-1`, `claude-fable-5`
   - Mythos: `claude-mythos-5-2`, `claude-mythos-5-1`, `claude-mythos-5`, `claude-mythos-preview`
   - Opus: `claude-opus-5-6`, `claude-opus-5-5`, `claude-opus-5`, `claude-opus-4-8`, `claude-opus-4-7`, `claude-opus-4-6`
   - Sonnet: `claude-sonnet-5-6`, `claude-sonnet-5-5`, `claude-sonnet-5`, `claude-sonnet-4-6`
   - Haiku: `claude-haiku-5-5`, `claude-haiku-4-5-20251001`

5. **Check the combination too.** Appearing on the list is not enough, since the executor and advisor must form a valid pair. One valid pairing is a `claude-sonnet-5` executor with a `claude-opus-5-6` advisor.

6. **Note the data retention terms.** The advisor tool is eligible for zero data retention (ZDR), with restrictions on Covered Models. The advisor model's output travels back in the API response, and after that response nothing is stored server-side.